**Q: Our legal team wants to know whether Enterprise Frontier Safeguards is generally available, and which terms it falls under. What do I tell them?**

Tell them that Enterprise Frontier Safeguards (EFS) is in beta. For companies on Claude Platform, Claude Platform on AWS, or Claude Models on Google Cloud (Anthropic managed), it is offered under the company's agreement with Anthropic. Examples of the terms involved are:

- the Internal use only terms
- the Commercial Terms of Service (https://www.anthropic.com/legal/commercial-terms)
- the Service Specific Terms (https://www.anthropic.com/legal/service-specific-terms)

These are examples of what the agreement can include, so have legal review them against your company's own agreement with Anthropic.